Go LSP (gopls) is a plugin in the Claude plugin marketplace. Its listing describes it as a "Go language server for code intelligence and refactoring." What it adds to Claude Code is gopls, the official Go language server, integrated so that it supports development work on Go projects.